Less than a cent, $0.008 USD, pays for 40,000 input tokens on Claude Opus 5.6 when they are served from cache. That is why a 1-hour Claude Managed Agents session with 50,000 input and 15,000 output tokens drops from $0.58 to $0.428 once four fifths of its input is cached. The arithmetic is 40,000 × $4 × 0.05 / 1,000,000, and the 0.05 is the prompt caching multiplier for cache reads on Opus 5.6, which should not be assumed for other models.